Answering a question about an InHeat heating zone or meter, or about a project, building, apartment or controller, calls for knowing how to use the InHeat Control connector and how to connect it in the first place. Claude gets both kinds of guidance from one component of InHeat Control, a read-only plugin for InHeat customers in the European Union. That component is the skill named "control".